Suppose one VM already runs an MCP tunnel on Claude Platform (research preview) under Docker Compose and you want two more hosts running it. Neither new host needs its own token or certificates, because the ones you have are valid across all replicas. What each host does need is the tunnel token in `TUNNEL_TOKEN`, a run of `docker compose up -d`, and, before those, the deployment files. You get the files there by copying over the whole `mcp-tunnel/` directory.